Targeting rules and page conditions are the first things to validate when a Zoom virtual-agent campaign fails to start on a web page. Network calls come next on the list, together with config/style responses, and both should be inspected. These steps are the recommendation of the Zoom plugin, the partner-built Claude plugin in Anthropic's knowledge-work-plugins repository. Its virtual-agent web troubleshooting guide places them under the heading "Campaign Not Triggering."